The certificate and key generated with OpenSSL as `data/tls.crt` and `data/tls.key` have to be visible inside the proxy container, and so does the proxy's config. The quickstart for MCP tunnels (a Claude Platform research preview for reaching private MCP servers) supplies both through read-only mounts in its Compose file:

```yaml
    volumes:
      - ./config/mcp-proxy.yaml:/etc/mcp-gateway/config.yaml:ro
      - ./data:/data:ro
```

With these mounts, the container finds its config at `/etc/mcp-gateway/config.yaml` and the TLS files under `/data`. They belong to the `mcp-proxy` service, whose image is `us-docker.pkg.dev/anthropic-public-registry/images/mcp-proxy`.